**Which object holds one user's activity in each Claude product**

One person's activity on a given day is reported product by product in the beta organization Analytics API of the Claude API. For Claude Tag, the metrics concern a single linked user and come in `BetaAnalyticsClaudeTagMetrics`. Claude Code activity for a user is found in `BetaAnalyticsClaudeCodeMetrics`. For Claude.ai, the matching per-user daily object carries the name `BetaAnalyticsChatMetrics`.

```
BetaAnalyticsClaudeTagMetrics object
BetaAnalyticsClaudeCodeMetrics object
BetaAnalyticsChatMetrics object
```